**No batch call for many projects**

Applying the same tag to 1,200 Claude projects means 1,200 separate requests, since each call to the beta project tag endpoints targets a single project, and seeding a list with 75 values adds 75 more because values go in one at a time. All of that traffic draws on one shared allowance that a bulk job must be paced around: the organization's Admin API rate limit.